**Q: Sometimes a subagent just sits there and my users think the app froze. Can the Claude Agent SDK for TypeScript tell me when it's only waiting on a rate limit?**

Watch the `tool_progress` messages. Version 0.3.214 of the TypeScript SDK added two fields to them, `subagent_type` and `subagent_retry`, so that clients can show a subagent waiting out an API rate-limit retry. Your interface can read these fields and display a waiting state for that subagent in place of an unexplained pause. Both fields are optional, so expect `tool_progress` messages that carry neither, and write the handler to cope with their absence.